**How do I define a nightly agent run as a file?**

*I want my reviewer agent to start on a schedule with a fixed opening instruction, all managed through `ant apply`.*

Write a deployment: a Markdown file in `deployments/`. `ant apply` (`ant` CLI 1.30.0 or later) treats the frontmatter as the Claude API request body, and the prose underneath becomes the message that opens every session. The schedule belongs in the frontmatter:

```markdown
---
name: Nightly review
agent: ../agents/reviewer.md
environment_id: ../environments/cloud.yaml
schedule:
  type: cron
  expression: "0 3 * * *"
  timezone: America/Los_Angeles
---

Review any open pull requests. Start with the oldest.
```

The `agent` and `environment_id` values here are relative paths to the files that define those resources.